Custom themes can reach Claude Code in three ways as of version 2.1.118. A plugin can ship them in a `themes/` directory. A user can hand-edit the JSON files kept in `~/.claude/themes/`. Or a user can create named themes and switch among them from within Claude Code, using the `/theme` command.